Amara teaches piano and wants to move her students from paying per lesson to a recurring monthly arrangement. Students come and go, so she needs to define the arrangement, sign people up and end it when someone moves away. She asks whether an AI assistant connected to her payments account has tools for recurring billing.

The PayPal MCP server in the Claude marketplace lists three subscription tools: `create_subscription`, `create_subscription_plan` and `cancel_subscription`. Their names correspond to Amara's three tasks. Defining the monthly arrangement points to `create_subscription_plan`, signing up a student points to `create_subscription`, and ending the arrangement for a departing student points to `cancel_subscription`. According to its listing, the PayPal MCP server allows AI assistants to programmatically access and manage payment processing on PayPal, and the page offers an "Add to Claude" button.